**Choosing what survives compaction**

Test results, edited file paths and the reasoning behind decisions are details that a Claude Agent SDK agent often needs after compaction has replaced its older messages with a summary. To steer what the summary keeps, write the list into the project's CLAUDE.md as its own section. The heading is free-form, because the compactor treats CLAUDE.md as ordinary context and recognizes the section by its intent rather than its title. `# Summary instructions` is one example label:

```markdown
# Summary instructions

When summarizing this conversation, always preserve:
- The current task objective and acceptance criteria
- Test results and error messages
```